After sharing a sprint board, an engineering manager gets three messages asking why a panel is blank. None of the three had linked the tool that the panel reads from.

Her board is a Claude Code artifact, a live page on claude.ai that pulls data through MCP connectors, by default using each viewer's own account. When she plans to share such a page, she can ask Claude to include a fallback message in each live section that names the connector it needs:

```text
Add a fallback message to each live section that names the connector it needs.
```

A viewer who's missing the connection then sees what to connect instead of an empty section. Connector calls from artifacts require Claude Code v2.1.209 or later on Pro, Max, Ultra, Team, or Enterprise plans.